`"name-only"` is a value for entries in Claude Code's `skillOverrides` setting. A skill set to it appears in the skill listing, the names and descriptions loaded into Claude's context, without its description. Because the listing has a limited character budget, applying it to low-priority skills frees budget for other skills. An entry in `skillOverrides` for a skill called `deploy` would read:

```json
"deploy": "name-only"
```